Fifteen is the cap on how many below-reorder-point SKUs appear in one table of the StockPilot weekly inventory report. They are ranked by urgency, so the item with the lowest `days_cover` comes first, and each row gives SKU, On hand, Reorder pt, Days cover and Action. That table is the Low Stock section of the weekly-report skill's template in Anthropic's anthropics/cwc-workshops repository.